**Q: Last time I checked, the Foundry client for Claude in C# had no tracing of its own, so I assumed I'd have to wrap every call by hand. Still true?**

That changed on 2026-10-14. Version 0.8.0 of `Anthropic.Foundry`, the Foundry package of the Anthropic C# SDK, added native OpenTelemetry tracing to the client. With that release the SDK emitted its own spans, and an application collected them by adding the `com.anthropic.sdk.csharp*` source to its tracer provider. Check which version your project references: native tracing arrived in 0.8.0, so a project on 0.7.0 (2026-06-09) or earlier needs an upgrade to get it.